A developer who is placing a Zoom Contact Center chat, video or campaign embed on a web page is working with the Zoom Contact Center SDK for Web. Handling engagement events, building app-context integrations and running Smart Embed workflows over `postMessage` fall in the same territory. In Anthropic's knowledge-work-plugins repository on GitHub, all of this work is covered by one skill of the partner-built Zoom plugin for Claude, named contact-center/web.